**Denying a tool call while letting Claude try something else**

To have an LLM reject a tool call in Claude Code without stopping Claude's work, the rejection reason needs to reach Claude as the tool error. A command hook gets this result with `permissionDecision: "deny"`. A prompt hook on `PreToolUse` does not do it by default: its `ok: false` denies the call, ends the turn, and prints the reason in the chat as a warning line. The setting that gives the prompt hook the adjust-and-continue behavior is `continueOnBlock: true`.

```json
{"type": "prompt", "prompt": "Block any Bash command that reads .env files", "continueOnBlock": true}
```